SKILL.md is the main instruction file that Claude writes when a user asks it to create a Skill. The file defines when and how the Skill activates. Claude delivers it as part of a complete skill structure, together with supporting reference files that it consults while working. Once the user adds the Skill to their Claude Skills library, it is immediately usable. Creating and using Skills needs code execution and file creation turned on in Settings > Capabilities > Skills.